**Three ways to continue once brand guidelines are saved**

A user whose brand voice guidelines have just been saved is given three options. The first is a walkthrough that takes the guidelines one section at a time. The second is to begin producing content through the `/brand-voice:enforce-voice` slash command. The third is to settle open questions, meaning ambiguities left unresolved during generation. Claude is told to make these offers by the guideline-generation skill in the Brand Voice plugin from Tribe AI.